# Calculating the Lifetime of a Federated Access Token

An `anthropic_federation_rule`, a resource in the public beta Anthropic Terraform provider, checks an external OIDC identity against match conditions and mints an OAuth access token scoped to a single workspace. The rule's arguments set who that token acts as, what it may do and how long it lasts.

`target` sets the identity, which is currently always a service account: `target = { service_account = { service_account_id = "svac_..." } }`. `oauth_scope` sets the space-separated scopes. OAuth callers are limited to `workspace:developer` or `workspace:inference`, and scopes such as `org:admin` need a Console session.

`token_lifetime_seconds` sets the duration. It accepts 60 to 86400 and defaults to 3600, which is one hour. The configured number is an upper limit, because minted tokens are capped by a formula that also involves the assertion, meaning the external token presented for exchange:

`max(60, min(this value, 2 × remaining assertion validity))`

Applying it to four cases gives these caps:

| `token_lifetime_seconds` | Remaining assertion validity | Doubled | Cap |
|---|---|---|---|
| 3600 | 7200 s | 14400 | 3600 s |
| 3600 | 600 s | 1200 | 1200 s |
| 86400 | 300 s | 600 | 600 s |
| 3600 | 20 s | 40 | 60 s |

The third row shows that raising the setting has no effect on the cap when the assertion is close to expiry. In the last row, the floor of 60 seconds takes over.

Deleting `token_lifetime_seconds` from the configuration keeps the current value. A rule set to 86400 stays there after the line is removed, so returning to one hour means writing 3600 explicitly.